**Automated security reviews in Claude Code**

Claude Code includes automated security review features that help developers find vulnerabilities and fix them before the code reaches production. They catch many common problems, but they are meant to complement a team's existing security practices and manual code reviews, not to replace them.

There are two ways to use them. The first is `/security-review`, a command typed in a Claude Code session whenever a developer wants an on-demand check. The second is a GitHub action, which runs through GitHub Actions and reviews pull requests automatically.

Both routes look for the same five families of vulnerability pattern:

- **SQL injection risks** are potential vulnerabilities in database queries.
- **Cross-site scripting (XSS)** is the injection of scripts on the client side.
- **Authentication and authorization flaws** are problems with access control.
- **Insecure data handling** covers problems with validating and sanitizing data.
- **Dependency vulnerabilities** are known issues in third-party packages.

Because the listed patterns are shared, the practical difference between the two routes is what starts the review: a person running a command, or a pull request being opened.

The features are available to all Claude Code users. That group includes people on an individual paid plan (Pro, Max, or Ultra), and it includes both individuals and enterprises that have pay-as-you-go API Console accounts.